# Briefing: Objects That Describe Request Handling in the Claude API's Beta Messages API

Several object types in the beta Messages API describe what happened to a request. They cover three topics.

**Prompt-cache reuse.** `BetaDiagnostics` holds request-level diagnostics. It explains why the prompt cache could not fully reuse the prefix of an earlier request, the one named by `diagnostics.previous_message_id`. Its counterpart `BetaDiagnosticsParam` currently carries that previous response id, which supports prompt-cache divergence reporting.

**Token counts under context management.** `BetaCountTokensContextManagementResponse` has a number field, `original_input_tokens`. The value is the original token count, taken before context management was applied.

**Fallbacks.** A fallback is an opt-in, server-side retry on a substitute model after the requested model declines for policy reasons. Four types relate to it:

- `BetaFallbackInfo` identifies a single hop of a fallback transition and includes a `model` field.
- `BetaFallbackInfoParam` likewise identifies one hop of such a transition.
- `BetaFallbackRefusalTrigger` signals that the `from` model declined for policy reasons.
- `BetaFallbackCreditUsage` reports what came of the `fallback_credit_token` that the request presented.

A question about incomplete cache reuse belongs to `BetaDiagnostics`, and a question about input size before context management belongs to `original_input_tokens`. For a transition between models, `BetaFallbackInfo` identifies the hop and `BetaFallbackRefusalTrigger` records the policy decline by the `from` model.